**Q: Notice of breach via /demand-draft in claude-for-legal: what sections?**

Seven, when no seed doc (a template document in your plugin configuration) is provided. The breach / cure notice skeleton in Anthropic's litigation-legal plugin opens by identifying the parties and the agreement, including its effective date. Next comes the obligation alleged to be breached, given by contract section and in plain language, followed by the breach itself with specific facts, dates and available evidence. The fourth part states what specifically would cure the breach and the cure period, taken from the contract or set at a reasonable length. The notice then gives the consequences of failing to cure (termination, damages, specific remedies in the contract), a preservation of rights, and the signature block.